Google Play is the place to go when a widget Claude made for your Android home screen asks for newer software. The requirements are Android System WebView 140 or later and the latest Claude app running on Android 12 or later. The widget names which one to update, showing either "Update the Claude app" or "Update Android System WebView." Claude-made widgets are a beta for Pro, Max, and Ultra users.